**A Mac with settings from two rollouts**

A film production company piloted Claude with one editor, installing settings for her account alone. Months later the Mac administrator deployed settings for the whole computer. Now the editor's app opens to the claude.ai sign-in page.

On macOS, Claude Desktop on third-party (3P) can show the standard claude.ai sign-in screen when the device has both a user profile and a machine profile for the app. That screen, appearing in place of the home screen, means the configuration was not read.

The administrator fixes it in this order:

1. Copy the keys that are still needed from the user profile into the machine profile.
2. Remove the user profile.

A configuration applied while the app is running is another common cause of the same screen, so the editor should fully quit and relaunch Claude Desktop if it was open during the change.